A software developer named Ingrid maintains her team's release checklist and writing style guide. Each time she revises the checklist, she goes hunting for old copies that teammates pasted into AI prompts, and one release note recently followed a version that was two months stale.

Claude Tag gives her a simpler arrangement. On Team and Enterprise accounts, it adds Claude to a channel in a team workspace like Slack. A team can direct Claude to docs such as style guides and checklists for it to cross-reference. Ingrid tags Claude in the release channel and points it to the checklist document instead of pasting in the text. If she updates the checklist later, Claude stays up to date by default, so she does not need to hand it the revised version again.